An IT administrator at a university keeps a spreadsheet that maps cryptic bucket names like `cs-prd-07` to descriptions such as "Computer Science research lab." He would prefer the readable label to live on the registration itself.

Create External Storage, the Claude API's beta endpoint for registering a bucket in the organization's own cloud account, accepts an optional `display_name`. It is a human-friendly name of 1 to 255 characters, so an empty string is too short. He sends it in the body of `POST /v1/organizations/external_storage`, with `efs-2026-10-01` in the `anthropic-beta` header:

```json
{
  "provider_config": {
    "type": "aws",
    "account_id": "111122223333",
    "bucket_name": "cs-prd-07",
    "region": "us-east-1"
  },
  "display_name": "Computer Science research lab"
}
```

The returned External Storage object carries a `display_name` field, which is null if none was set. Any tool he writes to show these names has to handle null, for example by showing `provider_config.bucket_name` instead.